**Choosing an event for cleanup, compaction or notifications**

Three different needs in a Claude Code plugin map to three different hook events, as laid out in Anthropic's hook-development skill. Cleaning up, writing logs, or preserving state at the close of a session calls for SessionEnd. Adding critical information that should be kept, just ahead of context compaction, is the job of PreCompact. Reacting to user notifications at the time Claude sends them is handled by the event named Notification.